**Background compaction on Google Cloud and Anthropic-hosted Foundry**

Background compaction, the Messages API beta (`compact-2026-09-04`) that summarizes a conversation while it continues, supports the same models on Claude Models on Google Cloud (Google managed) and Microsoft Foundry (hosted on Anthropic):

- Claude Fable 5.2, Fable 5.1, Fable 5
- Claude Mythos 5.2, Mythos 5.1, Mythos 5
- Claude Opus 5.6, Opus 5.5, Opus 5, Opus 4.8, Opus 4.7, Opus 4.6
- Claude Sonnet 5.6, Sonnet 5.5, Sonnet 5, Sonnet 4.6
- Claude Haiku 5.5

Microsoft Foundry (hosted on Azure) has its own, shorter list.